**A job queue that stores only the JSON**

In a birdwatching app, a background worker resends each user's last Claude request while the user is away from the phone. The queue saves the request body and nothing else, and the worker adds a fixed set of headers. Conversations that use a beta feature get their resends refused.

These resends are keep-alive requests: copies of the previous Messages API request, with `max_tokens` set to 0 and `stream` dropped, that renew the 5-minute prompt cache holding the conversation's prefix. A keep-alive request needs the original headers along with the original body. When the first call carried an `anthropic-beta` header and the replay omits it, the beta-gated fields in the replayed body are rejected.

The fix is to save each request's headers in the queued job, including any `anthropic-beta` value, and send them with the body.